**Claude is in a private channel but can't read it from elsewhere**

You ask Claude in a DM, or in a different Slack channel, about a private channel it already belongs to, and it says it can't read it. An invitation isn't the missing piece, because inviting Claude only enables work within the private channel. Move the request into that channel, adding Claude first if it hasn't joined. Claude Tag treats every private channel as readable from the inside only.